The brief-section-drafter skill in Anthropic's claude-for-legal repository separates echoing earlier submissions from repeating them. Echoing means using the same key terms, the same framing of the central issue and the same characterization of the other side's theory; the skill says this consistency reinforces the theory of the case and makes the record coherent. Repeating means lifting whole sentences, reusing distinctive phrasings so often the tribunal notices, or restating an argument verbatim without advancing it, and it is to be avoided. The skill warns: "A rebuttal that sounds like a re-read of the opening loses ground."